**Comparing the operators of the Google Drive search language**

In the Google Drive API v3, the `q` param of `files.list` holds a search expression. Each searchable field allows only certain operators, and the google-drive-api skill (google-drive plugin, anthropics/claude-tag-plugins repository) lists them in its endpoint reference.

| Fields | Operators | Example |
|---|---|---|
| `name`, `mimeType` | `contains`, `=`, `!=` | `mimeType = 'application/pdf'` |
| `fullText` | `contains` | `fullText contains '"exact phrase"'` |
| `modifiedTime`, `createdTime`, `viewedByMeTime` | `<=`, `<`, `=`, `!=`, `>`, `>=` | `modifiedTime > '2024-01-01T12:00:00'` |
| `parents`, `owners`, `writers`, `readers` | `in` | `'FOLDER_ID' in parents` |
| `properties`, `appProperties` | `has` | `properties has { key='x' and value='y' }` |
| `trashed`, `starred`, `sharedWithMe`, `visibility`, `shortcutDetails.targetId` | `=`, `!=` | `visibility = 'anyoneWithLink'` |

Several contrasts stand out. Of the text fields, `fullText` is the narrowest, since it has no equality test; an exact phrase is expressed by placing double quotes inside the single-quoted literal. Only the three time fields support ordering comparisons such as `<` and `>=`. The `in` operator reverses the usual word order, with the value first and the field second. Property searches use `has` followed by a braced key and value.

All of these terms share one grammar. `and` and `or` combine them, `not` negates, and parentheses group. Literals sit in single quotes, and a backslash escapes a `'` or a `\` within one:

```
name contains 'Ana\'s notes' and trashed = false
```